An instructor is preparing a setup handout for an evening Python course whose students use Claude Code. Their laptops differ: several have npm from earlier web projects, most have pip, and a few use pipx. She needs a way for each student to install the type checker.

The README of the pyright-lsp plugin, which provides the Pyright language server for Python in Claude Code, gives three alternatives for installing Pyright. A global install through npm looks like this:

```bash
npm install -g pyright
```

With pip, the command is:

```bash
pip install pyright
```

With pipx, it is:

```bash
pipx install pyright
```

Any one of the three is enough. The README marks pipx as "recommended for CLI tools", meaning command-line tools, so her handout can flag that route while keeping npm and pip as options.